**What Claude Code combines**

Claude Code brings four agentic concepts together inside the terminal: an agentic loop of gathering context, acting and verifying; a managed context window; tools; and configurable permissions. With these it can read a codebase, take action and verify its own work. That combination is what makes Claude Code fundamentally different from a chat window.